**The final re-run can unseat a result**

The final re-run of a measured latency search for a Claude API workload is a real test, and a chosen result can fail it. Two failures remove a result: missing the quality bar on the eval, or breaking the limit set on the second wait, a wait held to a limit alongside the one being shortened. The replacement is the next configuration in the result's tied set, or the next eligible configuration. That replacement gets its own re-run.